**Q: I'm new to this and curious: when the Claude Code Migration Kit had reviewer agents double-check the inventory, did they find anything worthwhile?**

A: They did. In Step 1 of Run 1 (toml 0.10.2, Python to TypeScript, 2026-06-10), skeptic reviewers checked the proposed inventory and confirmed 20/20 rows, yet found 7 evidence-quality defects. Some were off-by-one citations. One row claimed Python and JS "misbehave identically" in a case where Python raises TypeError and JS silently no-ops. The round also surfaced as UNKNOWN one construct that TypeScript cannot express, a dynamically created sentinel class. That finding led to amendment A1 of the rulebook, the rules that translation follows, which settled on a Symbol brand.